**Four Roles Compared in Claude for Financial Services**

Anthropic describes Claude for Financial Services, its offering for financial firms, role by role. Each role has its own documents, a share of the work assigned to Claude, and a decision that stays with a person.

| Role | Typical outputs | Claude's share | The professional's share |
|---|---|---|---|
| Investment banking | Pitch books, comps tables, and CIMs in PowerPoint and Excel | Assembles the analysis and formatting | Controls the narrative and valuation calls |
| Commercial banking | Credit memos, underwriting models, financial spreads, and covenant analysis in Excel | Pulls spreads, runs ratios, and structures the writeup | Owns the credit decision |
| Asset management | IC memos, performance decks, portfolio reviews, and portfolio attribution from holdings data | Synthesizes positions and attribution | Shapes the investment thesis |
| Insurance | Reviews of actuarial workbooks and regulatory filings in Excel | Validates formulas, flags anomalies, and drafts filing narratives | Retains sign-off on reserves |

A CIM is a confidential information memorandum, comps are comparable companies, and an IC memo is written for an investment committee.

The three banking and asset management roles center on producing new documents, whereas the insurance role centers on reviewing workbooks and filings. The last column follows a single rule, since Anthropic says that in each case the assembly falls to Claude and the judgment calls remain with the professional. Beyond these role-specific outputs, Anthropic lists general uses for finance teams: due diligence, market research, competitive benchmarking, financial modeling with audit trails, and the drafting of investment memos and pitch decks.